Suppose your server needs to ask whether a customer is still linked, or needs to call the unlink endpoint, in the beta of Claude Platform OAuth linked billing. An access token from just any federation rule is not enough: it must come from a Workload Identity Federation rule scoped to `workspace:developer`, the scope that rules get by default. The token stands for one particular identity, your app's operator service account, and both operations are authenticated as that account.